Samir writes the backend of a travel-booking startup's admin panel. A button there retires an unused Claude agent on AWS, and he assumed the server would reply with an empty body, so his handler throws the response away and shows only "Done".

The beta Archive Agent endpoint of Claude Managed Agents on Amazon Bedrock, `POST /anthropic/v1/agents/{agent_id}/archive`, gives him more to work with. It answers with HTTP status 200 and a `BetaManagedAgentsBedrockAgent` object, which represents a Managed Agents `agent` on Amazon Bedrock. An excerpt of Anthropic's example response looks like this:

```json
{
  "id": "agent_011CZkYpogX7uDKUyvBTophP",
  "name": "My First Agent",
  "type": "agent",
  "version": 1
}
```

Samir changes his handler to check for status 200, parse the JSON body, and show the agent's `name` and `id` in the confirmation message.